A buyer is about to ask three suppliers to price a bracket and needs to be sure the request carries the current drawing level. Claude for Manufacturing settles during onboarding where the part revision is kept, choosing one of three answers. It may be a named ERP field, such as `custitem_revision`. It may be a suffix on the item ID, recorded with its pattern; in `PN-10047-A`, for instance, it is the letter after the last hyphen. Or it may not be in the ERP at all and exist only on the drawing.

Two skills read this setting: `supplier-quote-request`, for its revision hard stop, and `quote-build`. The plugin's skills are instructed never to work out the suffix pattern by themselves.